**Requiring approval before sandboxed commands open a path**

Some paths can be kept closed to sandboxed commands in Claude Code until the user says yes. The user is shown a prompt, and the commands can open those paths only after being allowed there. Release 2.1.354, dated December 21, 2026, introduced this ability. The setting that holds these paths is `sandbox.filesystem.ask`.